Tomasz is building an internal admin page for a university research lab. Staff will pick a service account, pick a workspace and choose a new role from a dropdown. His mockup lists labels he made up, such as "owner" and "viewer", and he needs the real strings before wiring it up.

The page will call the Claude API's Update Service Account Workspace Member endpoint, part of the beta organization API. Its `workspace_role` body parameter, of type `BetaNoBillingWorkspaceRole`, allows four values:

- `"workspace_admin"`
- `"workspace_developer"`
- `"workspace_restricted_developer"`
- `"workspace_user"`

Tomasz replaces his invented labels with options that map to these four strings. The chosen value replaces the service account's current role in that workspace. His backend must call the endpoint with an `org:admin` OAuth access token, as Admin API keys are not accepted.